# Worked example: summarizing tool outcomes with TypeScript Agent SDK hooks

The goal is one log line per finished tool call, whether it succeeded or failed. A hook callback in the TypeScript Agent SDK has this type:

```typescript
type HookCallback = (
  input: HookInput,
  toolUseID: string | undefined,
  options: { signal: AbortSignal }
) => Promise<HookJSONOutput>;
```

`HookInput` is the union of every hook input type. There is one member per event, named after it, and each extends `BaseHookInput`. A helper that the callback calls can narrow the union on `hook_event_name`:

```typescript
function summarize(input: HookInput): string | undefined {
  if (input.hook_event_name === "PostToolUse") {
    const from = input.mcp_server ? "MCP tool" : "tool";
    return `${from} ${input.tool_name} ok ${input.duration_ms ?? "?"} ms: ` +
      JSON.stringify(input.tool_response);
  }
  if (input.hook_event_name === "PostToolUseFailure") {
    const tag = input.is_interrupt ? "interrupted" : "failed";
    return `${input.tool_name} ${tag}: ${input.error}`;
  }
  return undefined;
}
```

In the first branch the value is a `PostToolUseHookInput`. Alongside `tool_name`, `tool_input` and `tool_use_id`, it holds `tool_response`, typed `unknown`. The number `duration_ms` is optional, which is why the code supplies a placeholder.

The second branch handles a `PostToolUseFailureHookInput`. It shares those three tool fields, has an `error` string and no `tool_response`, and may include `is_interrupt`, `duration_ms` and `mcp_server`.

The label in the first branch relies on `mcp_server`, a `McpServerProvenance` value present when the tool comes from an MCP server. It requires Agent SDK v0.3.274 or later, so on earlier releases every call would be labeled "tool". The `PreToolUse`, `PermissionRequest` and `PermissionDenied` inputs carry the same field as the two shown here.